A roster entry in a Claude Managed Agents (beta) multiagent session is not limited to one spawn. The lead agent can start the same specialist many times, each in its own thread with a fresh context window, and give all of them identical input. An engineering lead, for instance, sends one set of changed paths and invariants to three concurrency-reviewer threads while a test writer works in parallel. Afterwards the lead merges the three reports and removes duplicate findings.